**Practice problems: limits, deletion and records in the Claude Files API**

**1. A 620 MB dataset needs to be stored. The organization currently holds 40 GB. Does it fit?**
It does not fit as one file. The organization is far below its 1 TB total, but each file is capped at 500 MB.

**2. An organization holds 900 GB, and 200 GB of it passed `expires_at` (the expiry timestamp set at upload) this morning. How much counts against the quota?**
700 GB counts. Content is released from the storage quota when the file expires.

**3. Is there any reason to call `DELETE /v1/files/{file_id}` on one of those expired files?**
Yes. An expired file's metadata stays readable for up to 30 days, and the call removes it immediately. On a file that has not expired, the same call removes it ahead of schedule. A deleted file cannot be recovered. It becomes inaccessible through the API shortly afterward, may persist in active Messages API calls and associated tool uses, and is handled under Anthropic's data retention policy.

**4. A cleanup script deleted files on Monday. The Compliance API was turned on the following Wednesday. Will its Activity Feed, which records uploads, downloads and deletions, show Monday's deletions?**
No. Operations performed while the Compliance API is off go unrecorded, and the records cannot be recovered afterward. It has to be on before the feed is relied on as an audit trail.

**5. An image that Claude produced through a skill is downloaded on the Claude API. What accompanies it?**
If it is a supported image file, it carries signed C2PA Content Credentials. This holds for supported image, video and audio files produced with the code execution tool, skill-created files included.